**Keeping history when the add-in ID changes**

Users who are moved from one store listing to another keep their data on the device, even when the new listing was published under a new ID. Browser storage lookups use a page's scheme, host, and port and ignore the add-in ID entirely. For Claude for M365, a new listing therefore means a new add-in ID and nothing more as far as storage goes.